**Is async tools availability decided per session or can it vanish midway?**

*Risk review question from my manager. Suppose Anthropic stops offering async tools for new sessions while we have Managed Agents work in progress. Does the feature get stripped from those sessions?*

It doesn't. In Claude Managed Agents (beta, header `managed-agents-2026-04-01`), existing sessions keep async tools if Anthropic stops offering them for new sessions. The effect shows up when you create another session: a request with `async_tools` gets a 400 with code `async_tools_unsupported` and a message that includes `is not available for this session`. You can then omit the field or contact support.

One separate failure belongs in your review: the Messages API can refuse async tools for a thread's model or your organization while a session runs, which appears on the stream as `model_request_failed_error`.